**Our admins rolled out a `deploy` skill to everyone, but our repo already has a skill called `deploy`, and I have my own as well. Does Claude Code merge them?**

No merging happens. When skills share a name, Claude Code applies only one of them, and the same is true for same-named subagents (isolated workers with their own context) and MCP servers (connections to external services).

If your organization deploys one through managed settings, Claude Code uses that one over any you saved for yourself or in the project. In your case the admins' `deploy` skill is the one in effect, provided they deployed it through managed settings. Ranking between personal and project versions only matters when no organization-managed version exists.